**Is there a default page size on Compliance API chat messages?**

*I assumed Get chat messages cuts off at some default page size, so I wrote a cursor loop. But I always seem to get everything at once. Am I missing messages?*

You aren't. If you leave out `limit`, the Compliance API's Get chat messages endpoint (Claude Enterprise organizations only) sends the chat's whole message set in a single response. Paging is something you opt into for very long chats, by passing `limit`, `after_id` or `before_id`. The response includes the cursor fields `has_more`, `first_id` and `last_id` for that purpose. This request sets a limit:

```bash
curl --fail-with-body -sS -G \
  "https://api.anthropic.com/v1/compliance/apps/chats/claude_chat_01H5CWunD7RpVJ5bHa8RCkja/messages" \
  -H "x-api-key: $ANTHROPIC_COMPLIANCE_ACCESS_KEY" \
  -H "anthropic-version: 2026-10-21" \
  --data-urlencode "limit=100"
```